# A conversation about selecting, copying and answering prompts in Claude Code

**Dana:** I work in fullscreen mode and prefer the keyboard. Can I select text that way?

**Luis:** Claude Code 2.1.348, from December 15, 2026, added keys for it. Make sure the prompt is empty and press `Shift+Left`. A cursor appears, and you select from there.

**Dana:** What about links in the output?

**Luis:** Put that cursor on one and press `Ctrl+]`, which opens the link under it.

**Dana:** My other problem is on the web. I copied a long conversation and parts were missing.

**Luis:** The same version added a Copy conversation button in Claude Code on the web. It's offered when copying a long conversation misses some messages, but only some cloud and Remote Control sessions have it.

**Dana:** A colleague uses screen reader mode and wants to add a comment when answering a permission prompt.

**Luis:** That release gave those prompts a note field. The order matters: select an option, then press Tab.

**Dana:** One more. Auto mode blocked a command of mine that had a pipe in it, and I could allow it only once.

**Luis:** That prompt was improved in 2.1.348 too. After auto mode blocks a command with pipes or `&&`, you can allow it for the session.